Inviting an external collaborator to a shared board with Claude is done by email. If your organization is on a Team or Enterprise plan, check Organization settings > Artifacts first, since "Email invitations outside your organization" has to be turned on for outsiders to be invited. Adding people to a board in Claude Whiteboards, which is in beta, begins by opening that board and clicking "Share."